The brand skill of the CoDesign plugin, listed in the Claude marketplace, applies a brand kit or brand style to an existing CoDesign / CE.SDK design. Its description calls the operation a rules-governed restyle and spells it out as "recolor + refont + logo + treatment by role". A free-form style change falls outside the skill's stated use.